A wedding-planning chat has two Python services that share one conversation store. The chat service falls back to another model when Claude refuses. The summary service uses a plain client and resends the same saved messages, some of which contain unfamiliar `fallback` blocks.

Those blocks mark handovers between models in client-side fallback (beta). A client that has `BetaRefusalFallbackMiddleware` takes `fallback` blocks out of the history before each request that it handles, which is why the chat service can save responses exactly as received. A client without the middleware forwards the blocks unchanged, and the API then requires a `server-side-fallback` beta on that request.

The summary service has two options: register the middleware with a non-empty fallback list and call Create a Message through the beta namespace, or send a `server-side-fallback` beta.